**Q: Drawing a coordinate grid over screenshots is a proven way to improve Claude's clicks, isn't it? I was going to add tiling too.**

Anthropic's results don't support that. Its May 13, 2026 guide "Best practices for computer and browser use with Claude", covering the Claude 4.6 family and Opus 4.7, reports internal evaluations in which three popular techniques gave no consistent uplift. Overlaying a visual coordinate grid did not produce reliable gains. Tiling, which means splitting a screenshot into quadrants or regions and sending them separately, did not improve click accuracy. The choice of resize algorithm made no difference either: PIL LANCZOS, sips and other common algorithms produced identical results, so Anthropic says to use whatever is convenient for your stack.

Anthropic notes that results may vary depending on the specific situation.